**`${user_config.*}` in a plugin's `headersHelper`**

*My Claude Code plugin passes `${user_config.KEY}` to its MCP header command. That used to work; now the server is reported as misconfigured.*

Versions before v2.1.207 substituted `${user_config.*}` values into `headersHelper`, the command that generates an MCP server's headers. Since v2.1.207, a plugin-provided helper can't reference them, because the command goes through a shell. Claude Code leaves the value unsubstituted and shows an error marking the server as misconfigured.

You have two alternatives. Move `${user_config.KEY}` into the server's `headers` field, which no shell parses, or let the helper script load the value from a config file.